The Model Context Protocol (MCP) and the Strands Agents SDK have separate roles in Anthropic's financial services guide to building autonomous AI agents. MCP, an open framework developed by Anthropic, is listed for providing agents with secure access to relevant data and tools. The Strands Agents SDK is listed for building and running agents with minimal code. Both appear among the services and solutions that, according to the guide, support agentic development on AWS.